**Q: Once an agent finishes its task in Claude Managed Agents, is the conversation gone, or do I need a cleanup job? A teammate told me zero data retention handles that.**

Plan on deleting things yourself. Sessions in Claude Managed Agents (beta) are stateful resources, and a session's transcript persists until you delete it. An agent completing its task doesn't remove it.

Your teammate's assumption is mistaken for the general case: Managed Agents is not eligible for zero data retention (ZDR). There is one exception, which is self-hosted Managed Agents under Legacy ZDR. Unless your deployment is both self-hosted and under Legacy ZDR, treat Managed Agents as outside ZDR.